**What exactly is the `thread` field I keep seeing on Claude Messages API requests? Is it a new endpoint with a different response format?**

It is neither. `thread` is one new request field on the ordinary `POST /v1/messages`, and the response is the usual message. The field turns on message threads, a beta feature in which the Messages API keeps a conversation on the server for a short time. Because the server holds the earlier turns, each later request sends only the new messages instead of the whole conversation.

Every request of a thread needs the beta header `message-threads-2026-08-12`. The storage is best-effort: a thread expires 5 minutes after its last request, so keep your own copy of the conversation for the cases when the API can't continue it.